Beatriz builds marketing sites for a dozen clients, each in its own folder. She uses HubSpot with Claude Code in nearly all of them, and she has been repeating the same connection command whenever she starts a new folder.

User scope ends the repetition. An MCP server is what connects Claude Code to an external tool such as HubSpot, and one added at user scope loads across all the projects on her machine. She runs this once:

```bash
claude mcp add --transport http hubspot --scope user https://mcp.hubspot.com/anthropic
```

The `--scope user` option is the necessary part, because the default, local scope, limits a server to the project where it was added.

Claude Code stores the user-scoped server in `~/.claude.json`, private to Beatriz's user account. It isn't shared with a team, so a collaborator on one of the client repositories won't receive it.